Currency is the format for both the tooltips and the y-axis ticks of line charts from Anthropic's `/build-dashboard` skill (data plugin, knowledge-work-plugins), because each callback hands its number to `formatValue` with `'currency'`. The y-axis starts at zero, the x-axis shows no grid, the legend sits at `'top'` with `usePointStyle: true` and `padding: 20`, and interaction is `{ mode: 'index', intersect: false }`. All of these Chart.js options are set in `createLineChart`.

```javascript
x: {
    grid: { display: false }
},
y: {
    beginAtZero: true,
    ticks: {
        callback: function(value) {
            return formatValue(value, 'currency');
        }
    }
}
```